**A mixed-language team wants faster symbol lookups**

Tomás leads a robotics group whose control code is in Rust and whose analysis scripts are in Python. He wants Claude Code to look up definitions without reading through the whole repository, and he wonders whether both languages are covered and what each engineer's laptop needs.

Code intelligence plugins handle this. They connect Claude to a language server so it can jump to definitions, find references, and surface type errors. The official Claude Code plugin marketplace offers them for TypeScript, Python, Go, Rust, and other common languages, so both of Tomás's languages are available.

The plugin alone isn't enough. It requires the language server binary for its language on every developer's machine. An engineer who works in both the Rust and Python code therefore needs both binaries installed locally, in addition to the two plugins.